"How much has this thing cost us since the 1st, and how do we turn it off?" asks the treasurer of a youth soccer league that pays for a match-report generator through its own Claude organization.

Both answers are in the league's Claude Console. With Linked billing, a beta feature of Claude Platform OAuth, the customer controls a linked app on the Linked platforms page (https://platform.claude.com/keys/linked-platforms). A member with the Admin or Billing role can see the app's cost for this month and set its spend cap, the monthly US dollar limit on what the app can bill them.

To disconnect the app, the treasurer does three things:

1. Click the app.
2. Click **Unlink**.
3. Confirm in the dialog box.

Anthropic then emails the league's Admin and Billing members. The email doesn't name who unlinked the app.